**The "weather" entry for a Ruby MCP server in Claude for Desktop**

The "weather" entry in `claude_desktop_config.json` registers the Ruby weather server from the Model Context Protocol (MCP) tutorial with Claude for Desktop. It tells the app two things: an MCP server named "weather" exists, and it is launched by running `bundle exec ruby weather.rb` in the directory given in `cwd`. On macOS and Linux it looks like this:

```json
{
  "mcpServers": {
    "weather": {
      "command": "bundle",
      "args": ["exec", "ruby", "weather.rb"],
      "cwd": "/ABSOLUTE/PATH/TO/PARENT/FOLDER/weather"
    }
  }
}
```